**The Human Resources plugin for Claude Cowork**

The Human Resources plugin adds people operations support to Claude Cowork. Its scope is recruiting, onboarding, performance reviews, compensation analysis and policy guidance. The plugin includes two skills that are called by slash command: `/performance-review`, which structures a review with self-assessment, manager template and calibration prep, and `/people-report`, which generates headcount, attrition, diversity or org health reports.